**Q: I saw something called Timebase Historian in the Claude marketplace. What is it?**

Timebase Historian is a plugin listed in the Claude marketplace, where it appears with an "Add to Claude" link. It is named after the system it works with. The listing describes Timebase Historian as "a time series historian built for easy adoption, fast industrial data ingestion, and millisecond queries." Those three qualities are the listing's own claims about the product. The plugin's skills let a user connect Claude Code to a Timebase Historian MCP server, look up datasets and tags, analyze process history, and write time-series values into existing tags.